# Review questions for an `anthropic_beta_deployment` configuration

These questions help a reviewer check a configuration for `anthropic_beta_deployment`, the Anthropic Terraform provider resource that deploys an agent with an environment, initial events and an optional schedule. The provider is in public beta, and breaking changes may require configuration updates.

**Does the cron expression use a shortcut?** Predefined shortcuts such as `@daily` are not supported in `schedule.cron.expression`. The line below needs to be rewritten with five fields.

```terraform
expression = "@daily" # not supported
```

**Are there extra fields or special characters?** Extended cron syntax is unsupported. That rules out a seconds field, a year field, and the characters `L`, `W`, `#` and `?`.

**Which attributes may appear in the memory store block?** `resources.memory_store` defines exactly three, `memory_store_id`, `access` and `instructions`, and the schema marks each one optional.

**Whose store does the ID point to?** A `memory_store_id` looks like `memstore_...`. The store has to be in the caller's own organization and in the caller's workspace.

**How long is the guidance text?** The maximum for `resources.memory_store.instructions` is 4096 characters. This text tells the agent how to use the store, applies to that particular attachment, and is rendered into the memory section of the system prompt.

```terraform
memory_store = {
  memory_store_id = "memstore_..."
  instructions    = "Record each day's order totals in this store."
}
```